When a person's name cannot be found, the HubSpot name fields stay blank: that is the rule in Anthropic's Small Business plugin. Where an email signature or calendar invite does supply a name, it goes into `firstname` and `lastname`. An email signature domain or a calendar organization, if either is available, supplies the value for `company`. The skill that fills in contact details this way is `crm-autopilot`.